**Removing a federation rule from a workspace in the Claude API**

A workload identity federation rule in the Claude API can be enabled for a workspace, and that link between one rule and one workspace is called an enablement. The Remove Federation Rule Workspace endpoint ends one enablement: it disables the named rule for the named workspace. The operation is an HTTP DELETE on this path:

```
DELETE /v1/organizations/federation_rules/{federation_rule_id}/workspaces/{workspace_id}
```

Both placeholders are string path parameters. The first, `federation_rule_id`, is the ID of the federation rule. The second, `workspace_id`, is the ID of the workspace for which the rule should be disabled. A caller may also send the `anthropic-version` header, which is optional on this endpoint. The credential has to be an OAuth access token with the `org:admin` scope, because Admin API keys are not accepted.

An operation is idempotent when repeating it leaves the system in the same state as performing it once. Removal has this property, and the request succeeds even when the enablement had already been removed. A client that sends the same DELETE twice gets a success both times.

The 200 response is a small object with three fields:

```json
{
  "federation_rule_id": "federation_rule_id",
  "type": "federation_rule_workspace_deleted",
  "workspace_id": "workspace_id"
}
```

The `type` field is `"federation_rule_workspace_deleted"`. The `federation_rule_id` field carries the tagged ID of the rule, and `workspace_id` carries the tagged ID of the workspace that the delete request named. Since a repeat request succeeds too, a 200 response does not show that this particular call was the one that removed the enablement.